Step 1 (Clarify) of `k12-lesson-plan-creation`, an Anthropic agent skill in the anthropics/k12-teacher-skills GitHub repository, governs what Claude asks a teacher before building a lesson. The skill tells Claude to read the subject reference file first. That file, such as `references/math.md` for a math lesson, defines the clarifying priorities and defaults for its subject. Claude may then ask at most 2 clarifying questions, picked by the file's priority ranking. For everything else it is to apply the file's defaults silently, without raising them with the teacher.